# Troubleshooting sales deal preparation in Claude

These entries cover using Claude to analyze past opportunities and build a deal prep artifact, the brief a salesperson scans before a call.

## Claude cannot find comparable deals in company data

Check whether a CRM (customer relationship management system) is connected. The connection is required, because Claude needs access to a system like HubSpot or Salesforce to search opportunities and pull deal data.

## The brief has the numbers but misses the informal story

CRM fields capture structured facts, including deal size, stage and close date. More informal thinking and notes live in places like email or Slack. Connecting those tools gives Claude both structured and unstructured intelligence to find and synthesize.

## The artifact looks ordinary

A request with no design direction gets Claude's default output. Add explicit quality markers to the prompt. Phrases such as "top-tier design" and "industry-leading aesthetic" push Claude toward stronger execution. For a healthcare deal, the request might read:

```text
This artifact should follow top-tier design standards. Create an
industry-leading MedTech company meets top creative agency aesthetic.
```

## The same instructions get retyped before every call

Turn the workflow into a Skill, a packaged version of your process. Instruct Claude to create a skill based on how you prefer to pull, analyze and format data. From then on, whenever you request a sales prep artifact, Claude automatically conducts the research and analysis using new data.